The Claude Tag guide for startups, published by Anthropic on November 13, 2026, features eight companies: Kikoff, NavigateAI, Campfire, Flagler Health, Moritz, Orderful, Valence and Descript. It compares them across five use cases, namely on call, thread to PR (pull request), company brain, self-serve data and routine reporting. Their adoption of Claude Tag in Slack varied: some had put Claude in nearly every channel, while others had gone deep on one or two specific use cases.